**I hold a personal CVP Defense Access grant and usually log in with the link Anthropic emails me. How am I supposed to sign in?**

Use Google or an equivalent identity provider. An individual who holds a Defense Access grant in Anthropic's Cyber Verification Program (CVP) must sign in to the Anthropic account that holds the grant only that way. Multi-factor authentication (MFA) must be enabled on the account from the date access is granted. By December 15, 2026, the Cutoff Date, the account must use phishing-resistant MFA, meaning a security key, a passkey, or a smartcard/PIV, and you must not use email magic-link sign-in. SMS, voice, emailed codes, authenticator-app codes, and push approvals do not qualify as phishing-resistant.